# Pairing session: wiring client tools into a resumable turn

Two developers are adding Resumable Messages, a beta feature of the Claude API, to an agent that runs its own tools.

**Noor:** My loop resumes while `stop_details.resumption.type` is `available`. Some response eventually has no such token. What then?

**Teo:** You switch on `stop_reason`. With the feature on, `stop_details` is always there, but once it holds no `available` token, the stop reason picks the path. `end_turn` closes the turn. You also need cases for `tool_use`, `refusal`, `schema_enforcement_failed`, `model_context_window_exceeded`, `max_tokens`, `server_timeout` and `pause_turn`.

**Noor:** For `tool_use` I take the calls in that last response and run them.

**Teo:** That can miss some. A turn spans several responses, and the earlier ones can contain tool calls as well. Add the last response's `content` to the turn's `assistant` message first, and then handle client tools with those earlier calls in view.

**Noor:** Suppose that tokenless response has tool calls but stopped with `refusal`.

**Teo:** Its calls don't run. The same goes for `schema_enforcement_failed`. That one is rare, and you discard the response as well.

**Noor:** One paused response had an `incomplete_tool_use` item in `incomplete_content`. Should I append it to the `assistant` message so nothing is lost?

**Teo:** No. `incomplete_content` shows the block that was cut off, and it exists for information only. Its items don't go back in `messages`, and your resume code can skip the field entirely.